A nonprofit's grant-report chatbot, written in Go, copies the workspace id from every Claude reply into the following request. Debug logs show that the copied value is sometimes blank. That workspace is the container used by code execution and Agent Skills on the Claude Messages API, and a response does not always have one. In the Anthropic Go SDK, `response.Container.ID` is the empty string `""` when the response has no container. Compare against it before reuse:

```go
if response.Container.ID != "" {
    next.Container.OfContainers.ID = anthropic.String(response.Container.ID)
}
```

The variable `next` is the follow-up `anthropic.MessageNewParams`, already built with `OfContainers: &anthropic.ContainerParams{Skills: skills}` in its `Container` union. With the guard in place, a real id is sent beside the same skills, and a response without a container leaves `ID` unset. The request goes through the non-beta `client.Messages.New`.